**I'm poking around the partner-built Zoom plugin in Anthropic's knowledge-work-plugins repo and found a user management example. What is it meant to help with?**

That file is the "User Management (Create/List/Update)" example doc in the plugin's rest-api skill, stored at `partner-built/zoom-plugin/skills/rest-api/examples/user-management.md`. It targets the questions that cluster in forums around "how do I list users / create users / search users" on Zoom. Four common tasks are covered: listing users with pagination, creating a user, updating a user's type or license, and deactivating or deleting users. The Zoom plugin itself is a Claude plugin for planning, building and debugging Zoom integrations.